# Decision Guide: Does Twinkle Hub Fit a Legal Research Question?

Legal and regulatory research is the first typical use named in the Claude marketplace listing for Twinkle Hub, an open data service. The others are policy analysis, tracking what an elected representative has said and proposed, procurement and property research, and fact-checking. For a legal question, the fit depends on the jurisdiction.

**If the question concerns Taiwan,** the listed legal material is extensive. Twinkle Hub has statute law with its full amendment history and the legislature's stated reasoning for each change. Court judgments, constitutional interpretations and precedents are listed as well.

**If it concerns United States federal law,** the relevant entries are the US Code, the Federal Register, and Congress's bills, votes and members. Related US data includes SEC filings, Federal Reserve data, Census data and federal spending. The US entry does not name court rulings.

**If it concerns South Korea,** both statutes and court precedents are listed.

**If it concerns Hong Kong,** the listing names the Legislative Council's Hansard (its record of debates) and bills, plus Monetary Authority data and spatial layers.

**If it concerns Japan or Singapore,** the listed coverage consists of the national open data catalogues.

**If the answer will carry legal effect,** consult the originating agency's published document, because that text governs. Twinkle Hub is an independent service and not an official government one.